Collecting input synchronously and then running the work asynchronously is possible within a single MCP tool invocation. The input stage consists of one or more `InputRequiredResult` exchanges from Multi Round-Trip Requests (SEP-2322), and the handoff is a `CreateTaskResult` from the Tasks Extension. SEP-2663 (Model Context Protocol, created 2026-04-27; Final and preserved as history, not the current specification) permits this sequence for any `tools/call` that supports both features.